**How do I offer a Claude plugin as optional, and how do I keep an unfinished one out of sight?**

Two options in your organization's plugin marketplace, which Team and Enterprise owners can create, cover these cases. Mark the optional plugin "Available to install": it appears on the **Discover** tab, and members add it on their own. Mark the unfinished one "Not available," which hides it from members. That hidden state is useful for staging a plugin that you aren't ready to offer, and equally for deprecating one that you're phasing out.